**All I want is a bigger monthly spend cap on Claude Platform on AWS. Can I skip most of the Request higher limits form? I see no box for it.**

Every field has to be filled in, though rough estimates are fine for the numbers. Your cap request belongs in the free-text field.

- **Which models?**: the models that need higher limits.
- **Peak tokens per minute**: your peak **Input** and **Output** tokens.
- **What are you building, and why do you need higher limits?**: your use case and reason. Ask for a higher tier or spend cap here.
- **Expected monthly spend**: a whole number of US dollars.
- **Contact email**: a single address for the reply.

Then click **Send request** in the Claude Console form.